**The default memo template of the launch-review skill**

The launch-review skill in Anthropic's product-legal plugin (claude-for-legal repository) includes a default memo template for use when no house format is specified. It opens with the work-product header and a title block:

```markdown
# Launch Review: [Feature name]

**Reviewed:** [date] | **Launch date:** [date] | **Reviewer:** [name]
**PRD:** [link] | **Ticket:** [link if connected]
```

Six headings follow in order: Bottom line; Findings by category, with skip-noted categories at the bottom; Action items, a table of item, owner, due date and blocking status; Escalations; Notes for next time, for patterns that should update the calibration table; and Citation check.